While reviewing a teammate's pull request for a property-viewing app, Chen notices that one shared settings list is being used for both iPhone and Android builds of the embedded meeting feature. She wonders whether every setting in it means something on both kinds of phone.

Not every one does. According to the architecture notes in the partner-built Zoom plugin (anthropics/knowledge-work-plugins repository), some options of the Zoom Meeting SDK for React Native are platform-specific. The notes name two: `logSize` is an Android option, and `bundleResPath` is an iOS option.

The split follows from how `@zoom/meetingsdk-react-native` is built. It is a wrapper around two native SDKs, ZoomSDK on Android and MobileRTC on iOS. In her review comment Chen asks her teammate to treat `logSize` as belonging to the Android build and `bundleResPath` as belonging to the iOS build.